Tomás freelances as a paid and organic social specialist. His clients are scattered: one lives on short video, another on search ads, a third on image boards. Before adopting a reporting tool, he needs to check that it reads from every platform they use.

For the Windsor.ai plugin in the Claude marketplace, the listing names these queryable advertising, analytics and social sources: Instagram, Meta Ads (Facebook Ads), Google Ads, Google Analytics 4, Google Search Console, Google Business Profile, Facebook Pages, YouTube, TikTok, TikTok Ads, LinkedIn Ads, LinkedIn Pages, Google Merchant Center, Microsoft Ads (Bing), Amazon Ads, Pinterest and Snapchat.

Some platforms appear twice, as with TikTok and TikTok Ads, or LinkedIn Ads and LinkedIn Pages, so Tomás should note which entry each client needs. The names are a sample, since the listing claims 350+ sources in total.